**Q: If I send my team a dashboard made with `/build-dashboard`, they can open it from the file alone, but the numbers won't be live. Have I got that right?**

You have both parts right. The `/build-dashboard` command in the data plugin of Anthropic's knowledge-work-plugins repository produces a fully self-contained HTML file, so you can share it with anyone by sending the file, and it opens directly in a browser. The dashboard is a point-in-time snapshot of the data embedded in it. If your team needs a real-time dashboard, the skill suggests considering a connection to a BI (business intelligence) tool instead.